**Questions and answers: which ID is the positional argument? (Claude Managed Agents, Go SDK)**

These calls sit under `client.Beta` and manage vaults (stores of MCP server credentials) and session resources (such as mounted GitHub repositories).

*What comes after `ctx` when adding a credential to a vault?*
The vault ID does. The call is `client.Beta.Vaults.Credentials.New(ctx, vault.ID, anthropic.BetaVaultCredentialNewParams{...})`. Its `Auth` union takes `OfMCPOAuth`, whose params set `MCPServerURL`, `AccessToken`, `ExpiresAt` and `Refresh`.

*Does updating that credential follow the same pattern?*
No. `Credentials.Update` takes the credential ID positionally, and the vault ID moves into a `VaultID` field. After a token refresh, the rotation looks like this:

```go
_, err = client.Beta.Vaults.Credentials.Update(ctx, credential.ID, anthropic.BetaVaultCredentialUpdateParams{
    VaultID: vault.ID,
    Auth: anthropic.BetaVaultCredentialUpdateParamsAuthUnion{
        OfMCPOAuth: &anthropic.BetaManagedAgentsMCPOAuthUpdateParams{
            AccessToken: anthropic.String("xoxp-new-..."),
            ExpiresAt:   anthropic.Time(time.Date(2026, time.May, 15, 0, 0, 0, 0, time.UTC)),
            Refresh: anthropic.BetaManagedAgentsMCPOAuthRefreshUpdateParams{
                RefreshToken: anthropic.String("xoxe-1-new-..."),
            },
        },
    },
})
```

Both tokens are wrapped in `anthropic.String` in this update, although the create params accept them as plain strings.

*How do I see what is mounted on a session?*
Pass the session ID: `client.Beta.Sessions.Resources.List(ctx, session.ID, anthropic.BetaSessionResourceListParams{})`. Resource IDs are in the result's `Data`, as in `listed.Data[0].ID`.

*Which ID replaces a repository's GitHub token?*
Use the resource ID from that list, and put the session ID in `SessionID`:

```go
_, err = client.Beta.Sessions.Resources.Update(ctx, repoResourceID, anthropic.BetaSessionResourceUpdateParams{
    SessionID:          session.ID,
    AuthorizationToken: "ghp_your_new_github_token",
})
```

*And archiving a vault?*
That call takes the vault ID and an empty params struct: `client.Beta.Vaults.Archive(ctx, vault.ID, anthropic.BetaVaultArchiveParams{})`.

In both update calls, the ID of the item being changed is positional and the ID of its parent is a field.